To see how much activity each chat project in an organization had on a particular day, a developer can use the organization analytics part of the Claude API, which is in beta. The per-project figures for that day come back in pages, and the pagination is cursor-based. The request that retrieves them is `GET /v1/organizations/analytics/apps/chat/projects`, and the Claude API reference lists it under Projects with the name Get Chat Project Usage.